The Federal Register API is an open JSON API that needs no authentication. Its endpoint, as verified in May 2026 for the regulatory-legal plugin's Regulatory Source Catalog, is:

```
https://www.federalregister.gov/api/v1/documents.json
```

It covers all federal rules, proposed rules, notices and presidential documents, and it returns the abstract, effective date, comment deadline and citation. The catalog, which serves the reg-feed-watcher skill in Anthropic's claude-for-legal repository, marks this entry "Use this first" on the grounds that most federal agency documents flow through it.